**Why Zoom SDK video can drop below HD**

Video in a Zoom SDK scales down on its own when the element that renders it is smaller than the dimensions a resolution requires, since resolution follows the rendered container size. Size is one of four influences on HD quality. The other three are network bandwidth, support for SharedArrayBuffer, and limits on concurrent streams. This explanation comes from the HD Video Resolution guide of the Zoom plugin, a partner-built plugin in Anthropic's knowledge-work-plugins GitHub repository.